`experimental.monitors` in a Claude Code plugin manifest (`plugin.json`) declares the plugin's monitors. Its value is either a path to a `.json` file holding the monitors array or the array written inline, and it defaults to `monitors/monitors.json`. Monitors don't start when Claude Code runs with the `-p` flag. As part of `experimental`, its manifest shape may still change.

```json
{
  "name": "deploy-tools",
  "experimental": {
    "monitors": "./config/monitors.json"
  }
}
```